Three numeric thresholds flag possible problems in Claude Code usage data: a cache-hit rate under 85%, any one prompt exceeding 2% of total tokens, and a subagent type whose calls average over 1M tokens each. Two further patterns carry no fixed number, namely cache breaks that cluster together and a project or skill taking a disproportionate share. Claude is told to check for all five when it writes the anomaly findings for Anthropic's session-report skill.